**Q: Doubling `budget_tokens` from 20,000 to 40,000 on Claude Opus 4.5 should roughly double answer quality, shouldn't it? Any downside?**

Don't expect that. In extended thinking, the deprecated Claude Messages API mode with a developer-set reasoning budget, a larger `budget_tokens` allows more reasoning, but the returns diminish and latency goes up.

Your jump also crosses a practical threshold. For budgets over 32,000 tokens, use batch processing to avoid timeouts, so a 40,000 budget belongs in a batch. `max_tokens` must also be higher than 40,000, since the budget has to stay below it. Before raising anything, check `usage.output_tokens_details.thinking_tokens` on current responses, because the budget is a target and Claude Opus 4.5 can stop well short of it.